Tomás administers Claude for a large social services network that moved to the Enterprise plan. His draft staff policy says only that the Primary Owner, the one person holding the account's top role, can export all conversations. A colleague asks whether that is the full picture of who can reach staff chats.

On Enterprise it is not. The organization's compliance tools can also access conversations through the Compliance API. The policy template in Claude Academy's nonprofit tutorial discloses this in its section on how Claude handles data, as a bracketed addition for Enterprise organizations. Filled in, Tomás's sentence reads: "Our Primary Owner can export all conversations, and our compliance tools can access them through the Compliance API." An organization on the Team plan drops the second clause and keeps only the Primary Owner export.